# How to restore web fetching in Claude Code when no page loads

Follow these steps when Claude can't fetch any page with the WebFetch tool.

1. **Run `/status`** in a terminal or VS Code session and read two lines. If `Organization configuration` lists `HIPAA`, WebFetch is off. If `Organization policy` says the policy didn't load and names web fetch, apply any fix the line names. No restart is needed in that second case, because WebFetch returns once a policy that allows it loads.

2. **Check your settings files** when `/status` shows neither. Look for `WebFetch` under `deny` and remove the rule. A rule that lives in managed settings has to be removed by your administrator.

3. **Check `CLAUDE_CODE_DISABLE_WEB_FETCH`.** A value of `1` turns the tool off. Unset the variable, then start a new session.

4. **Look for a `PreToolUse` hook that blocks `Agent` calls.** Claude starts `web-fetch`, the built-in subagent that reads pages for it, through the `Agent` tool. Blocking that tool means the page is never fetched. Turn the subagent off so that Claude calls WebFetch itself, by adding this deny rule to a settings file, or to managed settings for a whole organization:

```json
{
  "permissions": {
    "deny": ["Agent(web-fetch)"]
  }
}
```

5. **Confirm the rule in a new session.** Ask Claude to fetch a page and check that the subagent's signs are gone, such as a terminal permission prompt titled `Fetch · from the web-fetch agent`.

The rule in step 4 is ignored in your own settings files if your organization sets `allowManagedPermissionRulesOnly`. Ask your administrator to add it to managed settings.